`GET /consistency` on the Access Transparency transparency log (beta, Compliance API) returns a proof running from a checkpoint you hold to the latest checkpoint, a checkpoint being the log's signed commitment to all entries so far. Its counterpart, `GET /inclusion`, returns a proof for a single event. Neither endpoint is required: the Merkle hash tiles hold what you need to compute any proof yourself. Neither has to be trusted either, because you check the hashes that come back against a signed checkpoint.